**Review comments on a team's quick-start guide for Claude for Outlook**

A colleague drafted a short guide to Claude for Outlook, the add-in that brings Claude into the Outlook inbox and calendar, for staff who use Outlook on the web and new Outlook on Windows. These comments correct four lines.

**Draft line: "Ask Claude to answer an email and it sends the reply."**
Change this. Claude for Outlook drafts the message and leaves it unsent in Outlook's compose pane. Also mention that it drafts reply-alls and forwards as well as replies.

**Draft line: "Drafts always sound like you."**
The condition is missing. Claude writes in a user's voice if that user lets Claude learn it.

**Draft line: "Click Claude on the ribbon."**
The button may not be visible there yet. In Outlook on the web and new Outlook on Windows, the user opens or selects a message, selects Apps on its action bar or More apps on the ribbon, and then selects Claude. Add the step that keeps the button in view on the ribbon and the action bar: select More apps on the ribbon, right-click Claude, and select Pin. That Pin command affects only the button; keeping the Claude pane open across emails uses the pin icon at the top of the pane.

**Draft line: "Claude only works with email."**
This omits the calendar. Claude for Outlook finds meeting times across attendees and drafts invites into Outlook's native appointment form. It can also prepare a one-page brief for the user's next meeting, covering recent threads and attached documents.